**Q: Closed my laptop overnight while Claude Code waited out a usage limit. I thought it always resumed by itself, but this morning it was just sitting there. Why?**

The length of the sleep decides it. When a claude.ai usage limit resets while your computer sleeps for more than about 30 minutes, Claude Code doesn't continue on its own. It waits for you to press `Enter`.

You can get an alert for this state through a `Notification` hook with the matcher `quota_auto_resume_stale`. After a shorter sleep, Claude Code does continue the task, and it fires `quota_auto_resume_fired` instead. Both matchers require Claude Code v2.1.234 or later. Put the matcher name in the hook's `matcher` field in `~/.claude/settings.json`.